A startup founder already has an in-house assistant in his product and asks why he would add a second agent next to it. Notion faced that choice and added Claude Managed Agents, Anthropic's suite of APIs for building and deploying agents. Product manager Eric Liu said users were asking for Claude. They didn't want to use one agent to talk to another to get things connected; they wanted to be in Notion and say, "Claude, help me make this website." Integration was another reason: Notion just pulled in the API and it worked within the product. Liu also described a division of strengths. In his view, Notion's own agent is good at using Notion but not the best at coding, which Claude models are very good at.